A team lead copied a colleague's shortcut file into `~/.claude/keybindings.json`, and some of the shortcuts do nothing in Claude Code. She has been deleting entries one at a time to find the broken ones.

Claude Code already checks the file for her. It validates keybindings and writes warnings to the debug log. To see the details, she starts Claude Code with the `--debug` flag.

Seven kinds of problems produce a warning: invalid JSON, misspelled modifiers such as `ctl+k`, a space next to `+` in a key string such as `ctrl+ k`, invalid context names, unknown action names, conflicts with reserved shortcuts such as Ctrl+C, and duplicate bindings in the same context. A context is the part of the app where a block of bindings applies, for example `Chat` or `Select`. After she corrects an entry, Claude Code detects the change and applies it without restarting.